Archived environments and archived vaults count as unrecoverable session-creation errors for a scheduled deployment, the Claude Managed Agents (beta) feature that starts agent sessions on a cron schedule. When a trigger runs into one, it records a failed deployment run and pauses the deployment. For an archived environment, the run's error looks like this:

```json
{
  "type": "environment_archived_error",
  "message": "environment `env_01abc` is archived"
}
```